**I'm new to all this. If I hook up the Slack plugin from knowledge-work-plugins to Claude Code, what can my agent do in Slack?**

The plugin relies on the Slack MCP server, whose capabilities fall into four groups. Search finds messages, files, users and channels, covering both public and private channels. Messaging lets the agent send messages, retrieve channel histories and open threaded conversations. Canvas covers creating and sharing formatted documents and exporting content as markdown. User Management retrieves user profiles, including custom fields and status information.